To save time, Ingrid wrote a test script that skips the front of her banking assistant and calls each specialist's function directly, logging only pass or fail. She wants to know if that is enough to compare designs.

The Baseline step of Anthropic's single-agent-loop-kit asks more of an eval runner, the program that runs the tasks. It must call the app's real entry point, so that routing, retries and context assembly are all exercised. Ingrid's shortcut bypasses that entry point.

The runner must also record, per task:

- pass or score
- wall-clock latency
- input and output tokens
- the number of model calls
- which agents ran (`by_agent`)

The last field is there because the step's later chain check, which looks at chains of subagents, needs it.